**Q: Maintaining a 2024 integration with Claude 3. How were pictures passed in, and which file types worked?**

Images were base64-encoded and included as part of the Claude API request. Base64 is an encoding that represents a file's binary data as text. The supported formats were JPEG, PNG, GIF and WebP. These details come from the evaluation set of the Claude Cookbook "Retrieval augmented generation" guide, published July 2, 2024 and written for Claude 3-era models, so they describe image input at that time. An integration from that period would take an image in one of those four formats, encode it as base64 and place the encoded data in the request.